Claude Desktop for macOS, when deployed by administrators on Team or Enterprise plans, installs to `/Applications`. From then on it updates itself automatically each time a new version is released. The exception is an organization that has disabled auto-updates through enterprise policies, which are the administrator-set controls for the app. With that policy in place, the automatic updating does not happen.